**Q: I keep seeing "Now standing" at the bottom of some demos on Claude's product overview page. What is that marking?**

A: It marks a recurring task. On Anthropic's Claude product overview page, two illustrative demos labeled "Opus High" end that way. One keeps a running list of action items and owners and closes with "Now standing: after every meeting this week." The other is a weekly report: every Monday, Claude pulls last week's web, ad and channel numbers from Amplitude and Google BigQuery, compares them to the week before, flags anything that moved more than 10%, and builds a PowerPoint deck for the user to review before it goes out. That demo shows seven slides, one per channel, and closes with "Now standing: Mondays before stand-up."